A district technology coordinator is making an inventory of what each integration can actually do before the school year starts. For the one that saves teachers' materials from Claude into MagicSchool, he wants the exact list of actions it exposes.

The MagicSchool Connector's listing on the Claude marketplace names a single tool:

```
import_document_to_resource_library
```

That one tool matches the connector's import-only design. It saves new content that a user chooses to send into their MagicSchool Resource Library. No tool for reading, searching, retrieving or exporting is listed, and the connector cannot do those things with existing MagicSchool documents, Resource Library items, chat history, student data, classroom data, connected school systems or district knowledge. The coordinator's inventory entry is therefore one line long, with a note that the organization controls whether the connector is available.